**Q: At which stage of development did Classmethod use Claude Code? Just for writing new code?**

Classmethod used it across its coding workflows, from initial implementation through final review. Anthropic's customer story about the Japanese cloud integrator lists three kinds of work. For new code, Claude Code generated entire logic blocks from detailed designs. For code that was already written, it helped developers understand existing codebases 90% faster. For verification, it created comprehensive test suites. So writing fresh code was one use among several, and the 90% figure here refers to how much faster developers came to understand codebases, as reported in Anthropic's story.